# How the MCP Inspector reacts to bad configuration values

Invalid environment variables are not all handled alike in the MCP Inspector. Some produce a warning and are skipped, while others prevent startup.

**Dropped with a warning: extra host entries.** `MCP_INSPECTOR_ALLOWED_HOSTS` is a comma-separated list of additional hostnames that the web backend accepts in the `Host` header, meant for a reverse proxy that rewrites it.

| Entry | Result |
| - | - |
| `.example.com` | Admits the domain and its subdomains |
| `*.example.com` | Dropped (wildcard) |
| `https://example.com` | Dropped (scheme) |
| `example.com:8443` | Dropped (port) |

Paths and whitespace disqualify an entry as well. A port is unnecessary because ports are not compared. The visible consequence of a dropped entry is a `403`, the answer to any unaccepted `Host`. Some hosts pass without being listed: `localhost`, `*.localhost`, IPv4 and bracketed IPv6 literals, a non-wildcard bind host, and the hostnames in `ALLOWED_ORIGINS`.

**Ignored with a warning: an unknown secret store.** `MCP_INSPECTOR_SECRET_STORE` selects where credentials are kept, for the web, CLI, TUI and `mcpdo` clients. It recognizes `keyring`, `file` and `memory` regardless of case, and a recognized value skips the keychain probe. Anything else is ignored, and an empty value is equivalent to unset.

**Fatal at startup: incomplete TLS for the web UI.** Serving the UI over `https` takes both `INSPECTOR_TLS_KEY_PATH` (a PEM private key) and `INSPECTOR_TLS_CERT_PATH` (a PEM certificate or chain). A lone variable, an unreadable file or an unusable pair is a startup error, and no `http` fallback exists. Blank values count as unset.